**Is a hand-written agentic loop the only option with Claude?**

A developer building an agent on Claude Platform can write the loop that executes tools and returns their results, and can also let the SDK replace that loop. Anthropic's five-ring "Build a tool-using agent" tutorial teaches both in that order, using a calendar-management agent. Since every ring is standalone and runs alone in a new file, the manual version and its replacement can be tried separately. The SDK abstraction that gets swapped in for the manual loop is called the tool runner.